Members of a co-working space report broken chairs and flaky Wi-Fi on a facilities board, and a Python job has Claude condense the list. In the trace viewer, the job's own step and the Claude request appear as unrelated entries.

To connect Claude API spans to an application's OpenTelemetry trace, call the Anthropic Python SDK from inside one of the application's own spans. A span records one operation, and spans can nest:

```python
from anthropic import Anthropic
from opentelemetry import trace

client = Anthropic()
tracer = trace.get_tracer("my-service")

with tracer.start_as_current_span("summarize_issues"):
    message = client.messages.create(
        model="claude-opus-5-6",
        max_tokens=1024,
        messages=[{"role": "user", "content": "Summarize: chair broken, Wi-Fi drops on floor 2"}],
    )
```

The result has three levels. The `summarize_issues` span contains the SDK span, and the SDK span contains the API span. The call has to sit within the `with` block, and a tracer provider should be registered before the first call to be traced.